**Decision guide: can a data subject request get a templated reply from `/legal-response`?**

Anthropic's legal plugin includes the legal-response skill, which tells Claude to check escalation triggers before generating any response. The check asks whether the situation has characteristics that rule out a templated reply. The skill has universal triggers and category-specific ones for data subject requests, discovery holds, vendor questions, NDA requests and subpoenas. For a data subject request (a request for access, deletion or correction), two sets of questions apply, and a yes to any one means escalation.

**First, the universal questions, asked for every category**

- Is litigation or a regulatory investigation a possibility in the matter?
- Did the inquiry come from a regulator, government agency or law enforcement?
- Could the response create a binding legal commitment or waiver?
- Does the matter involve potential criminal liability?
- Is media attention involved or likely?
- Is the situation unprecedented, with no prior handling by the team?
- Do multiple jurisdictions impose conflicting requirements?
- Are executive leadership or board members involved?

**Second, the questions specific to data subject requests**

- Does the request involve a minor's data, or come from or on behalf of a minor?
- Is the requester a regulatory authority rather than an individual?
- Is the data subject to a litigation hold?
- Is the requester a current or former employee with an active dispute or HR matter?
- Is the scope unusually broad, or does it look like a fishing expedition?
- Is the data processed in a jurisdiction with unique requirements?
- Is special category data (health, biometric, genetic) involved?

The workflow continues toward a templated response only when no trigger is found.